An operations engineer at a hotel group is writing a runbook so that on-call staff can update the link between Claude and the room-booking tools while guests are still checking in. She needs the order of work.

The link is a Claude Enterprise MCP tunnel on a single Docker Compose host that meets the conditions for the no-gap method, which moves the host to a second Compose project. The five steps go in this order:

1. Make the change.
2. Start the new proxy (`mcp-proxy`).
3. Start the new tunnel client (`tunnel-client`).
4. Test the new project with tool calls from Claude.
5. Stop the first project.

Her runbook opens with one more rule: run every step in one shell, in the install's deployment directory. Step 2 records the project names in the shell variables `OLD` and `NEW`, and the later commands read them.